**Q: I've already built a basic embeddings-only retrieval setup. Does the RAG material in "Claude on Google Cloud" go past that, or is it intro-level?**

It goes further than embeddings alone. The "Retrieval Augmented Generation" section of the Claude Academy course "Claude on Google Cloud" is an implementation guide for production RAG systems. Text chunking and embeddings are covered, which will overlap with what you've built. Beyond those, it covers hybrid search with BM25, multi-index architectures, reranking and contextual retrieval. For someone with an embeddings-only pipeline, those last four topics are the likely new ground. Developing RAG pipelines with chunking, embeddings, BM25 search and contextual retrieval techniques is also one of the course's stated learning objectives.